`Listclipcomments` and `Deleteacomment` are the two operations under the Comment tag of the Zoom Clips API, as recorded in the Clips reference of the partner-built Zoom plugin for Claude. `Listclipcomments` lists a clip's comments. `Deleteacomment` deletes one comment, and its path carries both a `{clipId}` and a `{commentId}` placeholder.

```
GET    /clips/{clipId}/comments               # Listclipcomments
DELETE /clips/{clipId}/comments/{commentId}   # Deleteacomment
```